**Q: I just installed the Brand Voice plugin and the guidelines it generates have "Confidence" labels on them. Where do those come from?**

They come from the confidence scoring methodology in the plugin's guideline-generation skill. Brand Voice is a Tribe AI plugin for Claude Cowork, published in the anthropics/knowledge-work-plugins repository, and it turns scattered brand materials into brand guidelines. The methodology, kept in `references/confidence-scoring.md`, explains how to assign and interpret one of three ratings for each section of those generated guidelines: High, Medium or Low. High means a section is well-supported and actionable. Medium means it is reasonable but could use more data or team confirmation. Low marks a best-effort recommendation that the team is strongly advised to review.